The Active users section of the Claude for Government Analytics page shows how many distinct people used Claude, reported as daily, weekly and monthly active users. These counts cover fixed periods. The definition of active is specific: a user is included if Claude answered them at least once during the period being counted.